**Q: Can a subagent report something to the main agent before it's done, or does everything arrive at the end?**

It can report early. With async tools in Claude Managed Agents (beta), a subagent's final reply to the primary thread waits until the subagent's turn ends, but the subagent can send a message sooner.

There is also a quiet case to know about. A subagent can read a script's output and then wait without replying to the primary thread. The server can then remind it once to reply, and that reminder adds a model request, so allow for it when you count the session's requests.